A full HTTP stream response from the Claude Messages API is a sequence of server-sent events. It opens with `message_start`. Potentially multiple content blocks come next, each made of a `content_block_start`, potentially multiple `content_block_delta` events, and a `content_block_stop`. One or more `message_delta` events follow, and `message_stop` closes the stream. Anthropic recommends the client SDKs for streaming mode; a direct API integration has to handle these events itself.